**Q: Do I have to sign the state string my MCP server hands to the client between round trips, or is plain base64 JSON fine?**

That depends on what the state controls. Under Multi Round-Trip Requests (MRTR) in Model Context Protocol specification version 2026-07-28, the string is `requestState`, which the client echoes back when it retries. You may encode it in any format, including base64-encoded JSON, but servers MUST treat the returned value as attacker-controlled input. If it influences authorization, resource access, or business logic, you MUST protect its integrity, for example with HMAC or AEAD, and MUST reject state that fails verification. Integrity protection MAY be omitted only when tampering can cause nothing worse than the request failing.